The `rightmodel/` folder in Anthropic's GitHub repository anthropics/cwc-workshops holds the materials for "Picking the Right Model", one of the workshops at the Code with Claude conference. Its README carries the license identifier Apache-2.0 and a 2026 Anthropic PBC copyright line. It also states plainly that these are workshop materials, "Not maintained and not accepting contributions."